**What happens after a git credential is revoked**

Overnight, Kofi's git administrator revoked the token that the data team's runners use. In the morning, new Claude sessions fail before any work starts, and Kofi wonders whether waiting longer would help.

It wouldn't. When the git host rejects the credential of a Claude Code self-hosted runner, or none is configured, the runner retries a few times. It then fails repository preparation if the repository is the one the session pushes results to. A repository that the session only reads from is treated differently, and in some cases the runner skips it instead.

Kofi's fix is to give the runner a credential the host accepts, one that works without a prompt. The runner is the process that executes cloud sessions in a self-hosted environment, which is in public beta on Team and Enterprise plans.